Stock landscapes and blank rectangles appear in service-grid tiles when Canva autofills an email template, and thumbnails of the variations do not render in chat. Those two problems, as described by Anthropic's canva-creator skill in the small-business plugin, are why the skill puts Canva out of scope for emails entirely. Claude is told to write emails as text only and never to generate a Canva email design, including one framed as a "visual reference" or as a template for the owner to preview.